In the rfq-to-quote skill of Claude for Manufacturing, step 7 is the design step, which builds an internal estimating model in an Autodesk Fusion document and runs a document-integrity check before and after. If foreign geometry appears in that Fusion document, step 7 fails for the affected line. The skill then asks the user to restart Fusion, and it never builds on top of the foreign geometry.